**`agent.custom_tool_use`: handler and hook in one branch**

`agent.custom_tool_use` reaches your client whenever an agent on Claude Managed Agents (beta) calls a custom tool, and your client sees it before sending a response. The handler runs there, and so does logic that used to live in Claude Agent SDK `PreToolUse` / `PostToolUse` hooks. In Python, inside the event loop:

```python
case "agent.custom_tool_use":
    # former PreToolUse logic
    result = get_weather(**event.input)
    # former PostToolUse logic
    client.beta.sessions.events.send(
        session.id,
        events=[
            {
                "type": "user.custom_tool_result",
                "custom_tool_use_id": event.id,
                "content": [{"type": "text", "text": result}],
            }
        ],
    )
```